**A nightly job that fails on every attempt with 429**

A scheduled job gets status 429 from the Claude API, waits, tries again and gets the same result each time. None of the responses include `retry-after`. That pattern matches an organization that has reached its usage tier's monthly spend cap, a condition that lasts until access resumes no matter how often the call is repeated. To confirm it in code and tell it from a normal rate limit, read the response's error code.